**Q: Users say Claude now shows our hostname where our app name and logo used to be. All I did was rename our Sign in with Claude app. Is something broken?**

No, the live OAuth app is back in review. A new name, logo, or homepage saves immediately and triggers a review, and so does a new redirect URI unless the domain rules exempt it, as they do for `localhost`. While the review runs, people can usually still sign in, but they see the homepage's hostname in place of the app's name and logo.

A new homepage hostname is stricter: it limits sign-in to test users until Anthropic approves it. Organizations that Anthropic invoices need no review for changes. Sign in with Claude is in beta.